During a courier outage, a parcel-tracking chatbot leaves customers watching a spinner. Its hand-written loop keeps going as long as Claude asks for a tool, and nothing caps the number of failed tracking lookups.

On the Claude API, a failed client tool (one that your code runs) is reported with a `tool_result` block that has `is_error` set to `true`. That report doesn't necessarily end the attempts. The response that follows might contain a new `tool_use` block calling the same tool, and a loop that repeats whenever `stop_reason` is `tool_use` will run it again. For this reason your loop should limit how many retries it allows. The developer adds a counter for failed lookups, picks a ceiling that suits the product, and stops retrying once the count reaches it.